**Q: Is there an official Anthropic example that shows how to create fake inputs for testing a prompt? I'd rather start from working code than build it myself.**

Yes. Anthropic's Claude Cookbook has a notebook titled "Generate synthetic test data for your prompt template," published on August 16, 2024. It uses Claude and the Claude API, through the `anthropic` Python package, to produce synthetic test cases for a prompt template, meaning a prompt with placeholders that get filled in later. Claude invents realistic values for those placeholders. You can then use the resulting test cases to evaluate how the template performs and to improve it.